"Lay the groundwork" is a section of the Claude Academy course AI Fluency for Scientists (beta). It advises scientists to develop a plan before giving an AI their work, covering how they will collaborate with it and what data they feel comfortable sharing. Learners finish it with an understanding of different approaches to collaborating with AI and with rules for what they want to share.